For Workload Identity Federation with the Claude API, Anthropic has to be able to fetch the public keys of your Idira Secure Workload Access (SWA) trust domain. A reachable setup shows two results: an `issuer` value identical to your issuer URL, and a non-empty `keys` at the `jwks_uri` address. Test this without credentials from a machine outside your network, starting with the OpenID Connect discovery document at the trust domain's `oidc_discovery_url`. For tenant `acme` and trust domain `prod.example.com`, that request is:

```bash
curl -sS "https://acme.secretsmgr.cyberark.cloud/api/swa/trust-domains/prod.example.com/.well-known/openid-configuration"
```